Anthropic's November 19, 2025 article "How to create Skills: Key steps, limitations, and examples" explains how to write skill descriptions that actually trigger. A skill is a set of custom instructions for Claude, and its description field determines when it activates. The article advises focusing on capabilities and scenarios rather than generic keywords, and including action verbs, specific file types and clear use cases. As an example, it replaces "document processing skill" with "extract tables from PDFs and convert to CSV format for data analysis workflows."